# Which slash command? A task index for the Claude for M365 install plugin

The `claude-for-msft-365-install` plugin deploys the Claude for M365 Office add-ins for organizations that use an LLM gateway, Amazon Bedrock, Google Cloud Vertex AI or Microsoft Foundry. Besides its setup wizard, it exposes slash commands for individual jobs, which you run inside Claude.

**"I need the add-in manifest."** `/claude-for-msft-365-install:manifest` generates a customized add-in manifest XML.

**"I need the link for admin consent."** `/claude-for-msft-365-install:consent` generates the Azure admin-consent URL for the add-in's app registration.

**"Connection values differ by user."** `/claude-for-msft-365-install:update-user-attrs` writes per-user connection values via Microsoft Graph extension attributes.

**"MCP servers, skills or config differ by user."** `/claude-for-msft-365-install:bootstrap` builds a bootstrap endpoint for per-user MCP servers, skills and dynamic config.

**"A connection or sign-in is misbehaving."** `/claude-for-msft-365-install:debug` covers stale config after a manifest update, connection failures, an add-in that does not appear, and sign-in or admin-consent loops. It triages from the symptom, reads the text pasted from "Copy error details" on the connection-failed screen, and explains how each connection path works.

**"A user's device is about to be rebuilt."** `/claude-for-msft-365-install:export-data` makes a read-only copy of that user's chat history, skills, connector registrations and settings. Run it before the rebuild.

The two per-user commands are easy to confuse. `update-user-attrs` handles connection values and stores them through extension attributes, while `bootstrap` produces an endpoint for MCP servers, skills and dynamic config.